**Q: Before I spend an afternoon on the Claude Skills Cookbook, what does it say it offers?**

Anthropic's Claude Skills Cookbook, in the `skills/` folder of anthropics/claude-cookbooks, lists four key features. One is progressive disclosure, meaning that skills load only when needed. The other three describe the material itself. It has a financial focus, with real-world examples for finance and business analytics. It covers custom skills development, teaching you to build and deploy your own skills. It also offers what it calls "Production-Ready Examples," code that is meant to be adapted for immediate use. Skills, in this cookbook's terms, are packages of instructions, executable code and resources that give Claude specialized capabilities for specific tasks.